A developer at a podcast-hosting company is adding an "organization activity" feed to the team's internal admin tool. She already holds a key beginning `sk-ant-admin` that lists members and workspaces, and she assumes it will unlock everything the feed could show.

The part of Claude Platform that retrieves audit and activity data for an organization is the **Compliance API**, so that is the right place to pull the feed from. Her assumption about the key doesn't hold, though. Hers is a Console Admin API key, the kind that members with the admin role provision in a Claude Console organization, and it reaches only part of the Compliance API. Before designing the feed, she should compare the key types under "Which key do you need?" in the Compliance API setup guide and confirm that her credential covers the data she wants.